**The four-segment prompt caching layout for the Claude Messages API**

The four-segment layout spends all four available cache breakpoints, which are `cache_control` markers, on separate parts of a Claude request: tool definitions, reusable system instructions, RAG (retrieval-augmented generation) documents, and conversation history. A change invalidates its own segment and everything after it, while earlier segments stay valid. The layout works well for RAG applications with large document contexts, agent systems using multiple tools, long-running conversations that must keep context, and applications that optimize each prompt part independently.